"Code less, query more with sub-agents and data", Kenta Yamamoto's session at Code with Claude, is described as sharing two things. One is an Orchestrator + Sub-agent pattern, which the description says scales beyond coding. The other is an honest log of wins and misses. Yamamoto is with primeNumber and worked with Claude Code sub-agents for 30 days.